A controls engineer is puzzled: a motor failed, yet no alarm fired beforehand. She checks the limits and finds that none was crossed.

The breakdown-diagnosis skill in Anthropic's Claude for Manufacturing plugin reads sensor data for shapes, not only thresholds. The plant's historian logs temperature, vibration, pressure and spindle load at high frequency, and the skill pulls a configurable period from before the failure, called the sensor window. In that window Claude looks for excursions, trends and step changes as well as threshold breaches.

The skill's reference illustrates why with a vibration reading that climbed steadily for six hours and never once crossed its alarm limit. It describes that as a bearing failing in plain sight, while a threshold check reports nothing at all.